**Uploaded plugins after a configuration change**

Plugins that you uploaded yourself reappear after Claude Desktop on 3P automatically copies your earlier third-party sessions, and an enabled plugin stays enabled while a disabled one stays disabled. If none of them arrived, check with your administrator whether plugin uploads are turned off. The setting that controls this is `userPluginUploadsEnabled`, and switching uploads off there keeps the automatic copy from bringing your plugins.